**Artifact apps in Claude Desktop: two settings, two updates**

One organization setting lets members install artifacts as apps in Claude Desktop. A different one lets those installed artifact apps ask members for desktop features, for example notifications and keyboard shortcuts. Anthropic's Compliance API reports changes to both at `GET /v1/compliance/activities`, within `ClaudeOrganizationSettingsUpdated` activities. The desktop features change is the `ArtifactAppPermissionsEnabled` object, whose type is `artifact_app_permissions_enabled`, and the installation change is the boolean update `artifact_install_as_app_enabled`.